**`mcp.callTool` in Kotlin**

`mcp.callTool` runs a tool on the connected Model Context Protocol (MCP) server, taking a `name` and `arguments`. In the example Kotlin client, both come from `toolUse`, the `ToolUseBlock` in which Claude requested the tool. The name is `toolUse.name()`. The arguments are `toolUse._input()` converted to a `Map<String, JsonValue>` with a `TypeReference`, and an empty map is substituted if the conversion gives null. The client uses protocol version 2025-11-25 and does not connect to servers that accept only 2026-07-28.

```kotlin
val toolArgs = toolUse._input().convert(object : TypeReference<Map<String, JsonValue>>() {})

val result = mcp.callTool(
    name = toolUse.name(),
    arguments = toolArgs ?: emptyMap(),
)
```